**Comparison: five ways to get numbers out of Sentry**

The Sentry API reference in the `sentry-api` skill of Anthropic's claude-tag-plugins repository lists several GET endpoints that return counts or aggregates. In the paths below, `{org}` and `{project}` are slugs.

| Endpoint | Returns | Main parameters |
|---|---|---|
| `/api/0/organizations/{org}/events-meta/` | `{"count": N}` for matching events | — |
| `/api/0/organizations/{org}/events-stats/` | Time series | Discover parameters, `interval`, repeatable `yAxis` |
| `/api/0/organizations/{org}/stats_v2/` | Organization stats | `groupBy` and `field`, both required |
| `/api/0/organizations/{org}/sessions/` | Release health (crash-free rate) | `field`, `groupBy`, `interval`, `statsPeriod` |
| `/api/0/projects/{org}/{project}/stats/` | Legacy project event counts | `stat`, `since`, `until`, `resolution` |

The first two belong to Discover, Sentry's cross-project event query feature. In `events-stats/`, each `yAxis` is an aggregate.

`stats_v2/` has two required parameters. `groupBy` is repeatable and takes `project`, `outcome`, `reason` or `category`, and `field` is `sum(quantity)` or `sum(times_seen)`. It also accepts `interval` (`1h` or `1d`) and a `category` of `error`, `transaction`, `attachment`, `replay`, `profile` or `monitor`.

```
GET /api/0/organizations/acme/stats_v2/?groupBy=outcome&field=sum(quantity)&category=error&interval=1d&statsPeriod=14d
```

On `sessions/`, the `field` examples are different: `sum(session)` and `crash_free_rate(session)`.

Where an endpoint offers both time filters, a request may use only one. The relative `statsPeriod` (`1h`, `24h`, `14d`, `90d`) excludes the ISO-8601 `start`/`end` pair, and the pair is the route to ranges beyond the `statsPeriod` cap. Fourteen days is the default on most endpoints.